**Migration note: a forced tool call that works on Claude Opus 5 fails on Claude Opus 5.6**

Changing a model ID can break a request that relies on forced tool use. That feature makes Claude call a tool even when it could have answered directly. It is switched on through the `tool_choice` type: `tool` for a tool you name, `any` for one that Claude picks.

This Python SDK request is valid on Claude Opus 5, where `tools` is a list containing a `get_weather` definition:

```python
client = anthropic.Anthropic()

response = client.messages.create(
    model="claude-opus-5",
    max_tokens=1024,
    tools=tools,
    tool_choice={"type": "tool", "name": "get_weather"},
    messages=[{"role": "user", "content": "Is it raining in Seattle?"}],
)
```

On Claude Opus 5 the response begins with the `tool_use` block. No explanation precedes it, even on request, and no `thinking` block appears. The request would return an error if it also enabled manual extended thinking.

Swap in `claude-opus-5-6` and the API answers with a 400 error. Switching from `tool` to `any` doesn't help, and neither does any thinking setting. Eight models reject both types:

| Family | Versions that return 400 |
| --- | --- |
| Claude Fable | 5.2, 5.1 |
| Claude Mythos | 5.2, 5.1 |
| Claude Opus | 5.6, 5.5 |
| Claude Sonnet | 5.6, 5.5 |

Other models accept forced tool use.

To migrate, leave `tool_choice` at `auto`, which works on every model, and ask for the tool in the `user` message: "Is it raining in Seattle? Use the get_weather tool in your response." Parsing code needs an update too. Under `auto`, Claude Opus 5.6 may think or explain before calling, or may answer without a call, so look for a `tool_use` block.